Halfway through building a console helper that explains SQL queries, a developer has already isolated the right stream events but still cannot get readable words onto the terminal. The variable in hand is an event, and the helper needs the characters inside it.

The Claude API C# SDK takes a second step to reach them. Once a content block delta event has been picked from the stream into `delta`, the call `delta.Delta.TryPickText(out var text)` picks its text part. `Console.Write(text.Text)` then prints that text as it arrives. Joining both picks with `&&` means that printing happens only when both succeed:

```csharp
var aggregator = new MessageContentAggregator();
await foreach (RawMessageStreamEvent streamEvent in client.Messages.CreateStreaming(parameters).CollectAsync(aggregator))
{
    if (streamEvent.TryPickContentBlockDelta(out var delta) &&
        delta.Delta.TryPickText(out var text))
    {
        Console.Write(text.Text);
    }
}
```

`parameters` is the `MessageCreateParams` request. These pieces are for display; the complete reply should come from `aggregator.Message()` after the loop, not from concatenated deltas.